On Monday morning, the adoption dashboard at an architecture practice shows an empty activity chart and a usage table with no email addresses. The dashboard pulls from the Claude Enterprise Analytics API, and its `anthropic-version` header was raised to `2026-10-21` on Friday.

Both gaps come from field changes in that API version. The per-user usage report and the per-user cost report dropped `actor.email`; the address is now in `actor.email_address`. The activity summaries response dropped `summaries`; its contents are now under `data`. In Python, the two lookups become:

```python
email = row["actor"]["email_address"]   # was row["actor"]["email"]
activity = response["data"]             # was response["summaries"]
```

The dashboard displays only usage per person today, but the developer applies the email change to the shared parser so that a future cost table reads the right field too.